Brand, proprietary data, regulatory licenses and patents count as intangible assets, one of four moats on which every competitor is graded Strong, Moderate or Weak. The other three are scale economies (unit cost advantages at volume, minimum efficient scale), switching costs (depth of technical integration, contractual lock-in, behavioral habits) and network effects (strength of the user/supplier flywheel, cross-side versus same-side). This moat assessment opens Step 9, synthesis, of the competitive-analysis skill in Anthropic's anthropics/financial-services repository.